**Q: What does `claude_code_user_marketplaces_updated` mean? Is it an org-wide plugin setting changing?**

No, it concerns one user. This activity in the Claude Compliance API feed (`GET /v1/compliance/activities`) records that a user's Claude Code plugin marketplace selections were updated on Anthropic servers.

Its required boolean `deleted_all` is true when all of that user's marketplace selections were removed in one request. To see the size of a change, read the optional count fields: `keys_deleted_count` is the number of marketplace selections removed, and `keys_written_count` is the number added or whose source changed. The `new_value` and `previous_value` fields are withdrawn and never populated. The required `actor` field identifies who or what made the update.